Code Review, the Claude Code feature that reviews pull requests, drew both praise and requests from the teams that used it during its research preview. By Anthropic's account, those teams said it was catching real issues before a human reviewer looked at the pull request. They also asked for three things: reviews that were quieter, sized to each change, and faster. Anthropic reported this feedback on October 15, 2026, when it announced general availability.